Tomasz runs the network for a logistics firm. On Monday the Gdańsk warehouse staff could no longer reach their Claude organization, and he suspects someone edited an address range on the allowlist. He wants the old value back but never wrote it down.

Claude's Compliance API activity feed can give it to him. He queries for IP restriction updates:

```
GET /v1/compliance/activities?activity_types[]=org_ip_restriction_updated
```

In an `org_ip_restriction_updated` activity, the optional `previous_ip_range` field holds the IP range as it stood before the change, and `ip_range` holds the range after it, for example "192.0.2.0/24". The `previous_ip_range` field is absent unless the range itself was changed. An update that only turned a range on or off, or only turned the whole allowlist on or off, does not carry it. Tomasz therefore skips those records and reads the one where `previous_ip_range` is present.